A tooling engineer at a retailer is building a Go command-line utility for the add-on catalogs in his company's Anthropic organization. It needs three subcommands: show the catalogs, show one, and edit one.

In the Anthropic Go SDK, these are plugin marketplaces, reached through `client.Organization.PluginMarketplaces`. `List` calls GET /v1/organizations/plugin_marketplaces and returns `*pagination.PageCursor[anthropic.PluginMarketplace]`. `Get` (GET) and `Update` (POST) share the path /v1/organizations/plugin_marketplaces/{marketplace_id}, take the marketplace ID as a string, and return `*anthropic.PluginMarketplace`.

```go
page, err := client.Organization.PluginMarketplaces.List(ctx, anthropic.OrganizationPluginMarketplaceListParams{})

one, err := client.Organization.PluginMarketplaces.Get(ctx, marketplaceID, anthropic.OrganizationPluginMarketplaceGetParams{})

// body is an anthropic.OrganizationPluginMarketplaceUpdateParams
changed, err := client.Organization.PluginMarketplaces.Update(ctx, marketplaceID, body)
```

Each of the three methods has its own params type.